**Q: We have services in several languages and I was told to pin `max_tokens` for resumed turns, but grepping for it finds nothing in half the repos. What am I looking for?**

The name differs by Claude SDK:

| SDK | Spelling |
|---|---|
| PHP | `maxTokens` |
| Java | `.maxTokens()` |
| C# | `MaxTokens` |
| Go | `MaxTokens` |

The pinning advice has conditions. It applies on Claude Models on Google Cloud (Google managed) when you use prompt caching with Resumable Messages (beta), and it's for the Python, Go, Java, and PHP SDKs, where the value stays fixed for the whole turn. C# isn't in that group, even though it shares Go's spelling. There the general rule holds: every request body has `messages` before `resumption` and before other top-level fields that change during the turn.